An infrastructure lead at a manufacturer wants an always-on agent in the cloud to query an inventory system that lives only inside the company's private network. She does not want to open ports for it. Anthropic's answer is MCP tunnels in Claude Managed Agents, which connect agents to private-network systems over an outbound-only connection, with no exposed ports or public endpoints required. MCP is the Model Context Protocol, which standardizes how agents connect to servers exposing tools and data. In its April 22, 2026 article, Anthropic argues that production agents tend to land on MCP because they increasingly run in the cloud to scale and operate continuously. The systems they need, where data lives, work is tracked and infrastructure runs, are cloud-hosted too, and often remote and behind auth, where MCP provides the common layer.